`GET /v1/compliance/activities`, the Activity Feed endpoint of the Compliance API, returns one JSON object when a request succeeds. That object has four fields. The `data` field is an array of `Activity` records, which are the organization's activity events, and beside it sit `has_more`, `first_id`, and `last_id`. In a response that holds a single record, `first_id` and `last_id` can both carry that record's ID, for example `activity_01DeFgHjKmNpQrStUvWxYzAb`, while `has_more` is `true`.